A tool definition in the Claude API is an object placed in the `tools` list of a request. It has three parts: `name` identifies the tool, `description` says what the tool does, and `input_schema` describes the inputs, including their types and which ones are required. The Python example below defines `send_text_to_user`, whose single required input is a string called `text`:

```python
tools = [
    {
        "name": "send_text_to_user",
        "description": "Sends a text message to a user",
        "input_schema": {
            "type": "object",
            "properties": {
                "text": {
                    "type": "string",
                    "description": "The piece of text to be sent to the user via text message",
                },
            },
            "required": ["text"],
        },
    },
]
```